**Q: Say a trial gets shut down partway through. Who has to be told, according to Anthropic's clinical-trial-protocol skill?**

Section 10.2 of the protocol, as laid out by the clinical-trial-protocol skill in the anthropics/healthcare repository, calls for five notification steps upon early termination.

FDA is notified for IND (drug pathway) and IDE (device pathway) studies, within the timeframe that regulations require. The IRB (institutional review board) is notified immediately and given the reason for termination. All enrolled participants are sent a letter explaining the termination. Investigators at all sites are notified. Finally, the study's status on ClinicalTrials.gov is updated to "Terminated," with the reason included.